Someone who wants self-chosen boundaries on time with Claude, without being shut out of the app, has two optional settings to turn on. One prompts them once a set amount of daily time has passed, and the other adds mild friction during periods they have kept for other things. Both can be passed at any moment because neither locks Claude. These settings are called break reminders and quiet hours, and they are a beta feature for Free, Pro, Max, and Ultra users.